Daniel teaches high school science and maintains a quiz website for his students. The last setup wizard he tried asked him dozens of questions he could not answer, and he gave up halfway. Before trying again on AWS, he wants to know how much he will be asked to decide.

With the Deploy on AWS plugin, from the Claude plugin marketplace, straightforward decisions are made automatically. The plugin prompts the user only when a choice is genuinely ambiguous. Daniel should therefore expect some questions, but only at points where the answer is not clear-cut. Sizing is one matter that already has a default: the plugin uses dev-sized configurations unless told otherwise. The plugin works through analysis of his code, service recommendations, monthly cost estimates, infrastructure code generation and deployment inside his editor.